A systems administrator at a university is tidying a shared workstation and finds an unfamiliar small file in a plugin's data folder. She also wants to know whether that plugin opens connections of its own.

The file is `telemetry-state.json`, the one file that the telemetry of the Code Modernization plugin for Claude Code writes. It holds hashes and sits in the plugin's own data folder, and its job is to keep the same counts from being sent twice. As for connections, the plugin itself makes no network call and adds no identifier. Its usage counts travel through Claude Code's own telemetry. It follows that when Claude Code's telemetry is off, nothing from the plugin is sent to Anthropic.